A circuit-board design tool lost an autorouting job seconds after a request to Claude failed. The engineer is puzzled: the client was created with `anthropic.Anthropic(max_retries=10)`, yet the log shows no retries at all.

The tool is built on Anthropic's sample Python loop for async tools on the Claude Messages API, where slow work like autorouting runs in the application while Claude continues. A request error ends that loop in two cases. One is that the last of the 10 retries fails. The other is that the SDK doesn't retry the error in the first place, which matches a log with no retries.

The cleanup is the same in both cases. The `finally` block adds any unsent final results to `messages`, stops the work of each running call, and ends each such call with a `failed` result in `messages`.